# Novasol in the Claude marketplace

Novasol is a plugin listed in the Claude marketplace under the description "Search holiday homes across Europe". According to the listing, NOVASOL helps travelers discover holiday homes, holiday apartments and vacation destinations across Europe. The listing describes the reach of the search as thousands of bookable holiday properties across 18 European countries, and says that the search takes place entirely within a conversation with Claude.

## One tool

The listing names a single tool for the plugin, `search-properties`.

## What goes in

The traveler describes the trip to Claude. Five kinds of information make up the request: where the traveler wants to go, when, how many guests there will be, the budget, and any must-have features.

## What comes back

The reply takes the form of a ranked carousel of matching homes, meaning a series of results placed in order. The listing says the carousel presents six details about the homes:

| Detail | What it tells the traveler |
|---|---|
| Name | Which property it is |
| Location | Where it is |
| Price | What it costs |
| Review score | How it has been rated |
| Bedroom count | How many bedrooms it has |
| Pet policy | What its rules on pets are |

Several of these details can be read against the request. A traveler can set the price beside the stated budget, the location beside the chosen destination, and the bedroom count beside the number of guests.